**Checking a model ID before building a progress-reminder loop**

Before writing an agent loop that counts silent steps and asks Claude for an update, a developer should confirm that the chosen model returns progress updates in its `thinking` blocks. Two Sonnet models qualify (`claude-sonnet-5-5` and `claude-sonnet-5-6`), as do two Opus models (`claude-opus-5-5` and `claude-opus-5-6`). Mythos support covers `claude-mythos-5-1` and `claude-mythos-5-2`, and Fable support covers `claude-fable-5`, `claude-fable-5-1` and `claude-fable-5-2`. On each of them the capability is a beta, turned on with the header `thinking-display-updates-2026-08-18`.